# Decision Guide: Which employment-legal Command Fits the Task?

When setup finishes, the cold-start-interview skill of the employment-legal plugin (Anthropic's claude-for-legal repository) offers a tailored list of the work the plugin does best. The list exists for users who don't yet know where to begin or what the plugin can do, and it is left out when a concrete first task was already named during the interview. The six entries map to situations as follows.

- **An offer letter or restrictive covenant needs review.** Use `/employment-legal:hiring-review`, which runs a jurisdiction check on non-compete enforceability, pay transparency and required notices.
- **A termination is under consideration.** Use `/employment-legal:termination-review` to have severance, release, final pay timing and high-risk indicators flagged before the decision.
- **A worker's status is unclear.** Use `/employment-legal:worker-classification`, which sorts the engagement as employee, IC, temp or vendor and includes misclassification gap analysis.
- **A wage/hour question spans several states.** Use `/employment-legal:wage-hour-qa`, which routes it against the jurisdictions in the company's footprint.
- **A new country is on the roadmap.** Use `/employment-legal:expansion-kickoff` to plan the employment-law workstream.
- **An internal investigation is starting.** Use `/employment-legal:investigation-open` to create the privileged workspace, start the log and route interviews.

With nothing pressing, the skill's own suggestion is a trial run of `/termination-review` on a hypothetical termination, since that skill is the most likely to show how the risk calibration reads.

One step should come before the first review of any kind: connecting a research tool. Citations are all flagged as unverified when none is connected, and they are verified against a current database when one is. In Cowork the path is Settings → Connectors. In Claude Code the tool is authorized when a skill prompts for it.